**Q: So MCP is stateless now. Doesn't that mean my client has to rediscover the server before every single call? That would double my round trips.**

No. In Model Context Protocol (MCP) version `2026-07-28`, the response to `server/discover`, the request that returns a server's identity, capabilities and supported versions, is typically cacheable. Your client can reuse it instead of repeating the discovery flow for every request.

A discovery result can carry caching fields like these:

```json
"ttlMs": 3600000,
"cacheScope": "public"
```

`ttlMs` is a freshness hint in milliseconds, one hour in this example, and `cacheScope` indicates who may reuse the response.

Statelessness only means that each request holds all the information needed to process it, through the protocol version and client capabilities in its `_meta` field.